**Q: My understanding is that Realized Gains & Losses in TRES Finance only has gain figures, so I'd need the Transaction Ledger next to it for the transaction details. Correct?**

No. The TRES Finance Realized Gains & Losses report contains everything in the Transaction Ledger. On top of that it adds Cost Basis ($), Realized Gain ($), COGS ($) (cost of goods sold), Running Balance (T), Running Balance ($), Inventory Method and ERP Account columns, where ERP means an enterprise resource planning system. The TRES Finance report catalog lists these uses for it: tax filing, capital gains reconciliation, cost basis audits that verify COGS per method, ERP pre-checks that review the account columns, and lot-level analysis.